"Strip what isn't needed" is the rule in Claude Academy's AI Fluency for Small Businesses course for removing identifying details before sharing data with AI. Start by making a copy of the document and work on that. Replace names with placeholders such as "Customer A" or "Vendor X." Remove exact figures if they aren't needed, and delete contact information entirely.